`break` ends a Python manual streaming tool loop on the Claude API in three situations: the stop reason is `end_turn`, the response holds no `tool_use` blocks, or the stop reason is `refusal`.

```python
tool_uses = [b for b in response.content if b.type == "tool_use"]
if response.stop_reason in ("end_turn", "refusal") or not tool_uses:
    break
```

All three count as normal exits with nothing to run. The refusal case needs attention, because `tool_uses` may be non-empty: a refused turn can include a `tool_use` block whose input was cut off partway. That block must never be executed.